With a weekend to prototype a simple video call for his running club, a freelancer named Ben wonders whether he can write handlers for the few events he cares about and skip the rest.

He cannot skip them. The Zoom plugin's delegate methods reference for the Zoom Video SDK for Windows says that all 80+ methods of `IZoomVideoSDKDelegate`, the SDK's callback interface, must be implemented, even if empty. Its advice is to copy its template, implement all methods, and focus on session, user, video and audio events for basic functionality. The template begins this way and continues through every callback:

```cpp
class MyDelegate : public IZoomVideoSDKDelegate {
public:
    void onSessionJoin() override {
        // Called when successfully joined session
    }
```

Ben copies the complete class, writes logic in methods such as `onSessionJoin`, `onUserJoin`, `onUserVideoStatusChanged` and `onUserAudioStatusChanged`, and leaves the whiteboard, subsession and broadcast streaming methods in place with empty bodies.